A developer maintaining a legal-intake agent wants to get ahead on an update, so she starts adding the next version's options to the live server's configuration. She also isn't sure how many versions' worth of notes apply to her.

For self-hosted Claude Managed Agents, the upgrade guide groups required changes into "From" sections, one per earlier release, such as "From 0.18.0". Start with the first, which covers the newest listed release, and work back, stopping after the one for the release currently installed. A deployment on 0.17.0 or earlier therefore applies the "From 0.18.0" items too.

Unless an item says otherwise, make each change before the maintenance window and edit only the new release's files. The live configuration should stay untouched, because the old release doesn't start with a setting that it doesn't support.